**Decision guide: ask or assume when discovery information is missing**

Claude's instructions in the proposal-builder skill, part of Anthropic's Small Business plugin, include a rule for gaps. A gap is something missing from the discovery material (the notes, recordings or documents describing a customer's job) that would change the price. Each gap is resolved in one of two ways, "and never a third."

**Does the answer materially change the price, and can the owner get it quickly?** Then Claude is to ask. The question goes to the business owner for whom the proposal is being drafted.

**Does the job need to move?** Then Claude is to assume, in writing. The assumption belongs in the proposal itself, in text that the customer can see. The skill's sample wording is:

```
This quote assumes roof access by existing ladder. If a crane or lift is
required, add USD 1,800.
```

The first sentence names the condition that the price depends on. The second states what gets added if that condition turns out to be wrong and a crane or lift is needed.

**Is it ever acceptable to pick a likely value and say nothing?** No. The instruction is "Never guess silently." The skill reasons that a number resting on an assumption nobody can see is the mechanism by which a profitable job becomes a loss.